# Team Style Guide: Placing `cache_control` Markers and Ordering Claude API Calls

These conventions apply to services that use prompt caching on the Claude API. A breakpoint is a `cache_control` marker that ends a cacheable prefix.

**Rule 1. Keep each breakpoint within reach of the last entry.** A breakpoint looks back no further than 20 positions. An older entry goes unfound, and the request misses without any warning. In long turns, add an intermediate breakpoint every ~15 positions, or mark a block within 20 positions of the previous turn's last cached block.

**Rule 2. Count positions, not blocks.** On the Claude API, consecutive `tool_use` blocks collapse into a single position, as do consecutive `tool_result` blocks. A turn with many parallel tool calls needs no extra marker for that reason. Apply Rule 1 to long sequential tool loops and to turns with many text or image blocks, which can pass 20 positions.

**Rule 3. In a pre-warm, mark what real requests share.** A pre-warm is a `max_tokens: 0` request that writes the cache ahead of traffic. Its marker goes on the last shared block, either the system prompt or the tool definitions:

```json
"system": [
  {"type": "text", "text": "<large shared prompt>", "cache_control": {"type": "ephemeral"}}
]
```

Reviewers should reject a marker on the placeholder user message, which may be any non-whitespace string and is read during prefill but never answered. They should also reject top-level automatic caching in this request, because it keys the cache to the placeholder.

**Rule 4. Stagger fan-outs.** For N requests over one prefix, send 1 request and wait for its first streamed token only, not the whole response. Then release the remaining N-1, which read the entry that the first request wrote.